**Finding unsuccessful document deletions in Claude projects**

A request to remove a project document does not always succeed, and the Compliance API logs the failure as an activity of its own. Such a record always says which Claude project was targeted, in `claude_project_id`. It may also say which document (`claude_project_document_id`, for example "claude_proj_doc_01HX...") and give its name in `filename` if the name is known, though either field can be missing or null. The type to filter on is `claude_project_document_deletion_failed`, whose object is `ClaudeProjectDocumentDeletionFailed`.

```
GET /v1/compliance/activities?activity_types[]=claude_project_document_deletion_failed
```